Legal and compliance work at 1.3%, sales and revenue operations at 4%, data analysis and business intelligence at 5.8%, and research and intelligence at 6.4%: these four shares of sampled sessions belong to categories that Anthropic said line up cleanly with familiar knowledge-work functions. They come from "How people are using Claude Cowork," Anthropic's analysis of Claude Cowork sessions collected May 11–31, 2026 and sorted into 20 categories of work.